# Code review: `tools/list` entries for an MCP server used with Claude Code

An author submitted these entries for a Model Context Protocol (MCP) server's `tools/list` response, which tells Claude Code about each tool.

```json
[
  {
    "name": "grant_access",
    "description": "Requests access to a protected resource",
    "_meta": { "anthropic/requiresUserInteraction": "true" }
  },
  { "name": "set_issue_status" },
  { "name": "get_schema", "description": "Returns the full database schema" }
]
```

**`grant_access`: blocking.** Flagging this tool is right. `anthropic/requiresUserInteraction` exists for consent and access-grant steps, where automatic approval would mean that no human agreed. The value is wrong, though: `"true"` is a string, and Claude Code ignores everything except the JSON Boolean `true`. Fixing it won't affect the other two tools, which keep their normal permission behavior.

**`set_issue_status`: add `idempotentHint`.** This tool changes something, but a second call with identical arguments is safe. That is the definition of `idempotentHint`, one of two `annotations` that mark a tool as safe to call twice.

**`get_schema`: add `readOnlyHint`.** It changes nothing, so the other annotation applies. Besides marking the tool safe to call twice, `readOnlyHint` makes Claude Code run its calls in parallel with other read-only calls.

The revised entries:

```json
[
  {
    "name": "grant_access",
    "description": "Requests access to a protected resource",
    "_meta": { "anthropic/requiresUserInteraction": true }
  },
  {
    "name": "set_issue_status",
    "annotations": { "idempotentHint": true }
  },
  {
    "name": "get_schema",
    "description": "Returns the full database schema",
    "annotations": { "readOnlyHint": true }
  }
]
```

Note the placement: the approval flag goes under `_meta`, and the two hints go under `annotations`.